**Q: My Claude Code sessions run out of room way faster than I'd expect, even when I haven't typed much. Is there some way to see what's eating the space, and can I cut it down?**

Run `/context`. It breaks down what is consuming the context window: the system prompt, tools, memory files and messages.

If tools take a large share, turn off MCP servers you aren't using, which removes their tool definitions from context:

```text
/mcp disable <name>
```

If memory files are the heavy part, trim large `CLAUDE.md` files. Another option is to move instructions out of them and into path-scoped rules, which Claude Code loads only when they are relevant. Each of these steps frees space and helps when you are hitting `Prompt is too long`.